**Four small businesses using Claude, compared**

Lina Ochman, Head of U.S. SMB at Anthropic, described these four firms in her September 10, 2026 account of the Claude SMB Tour, Anthropic's workshop series for small business owners. The results are as she reported them.

| Business | Task | Reported result |
|---|---|---|
| Tony Severino's Chicago-area painting firm, which he has run since 1984 | Claude reads PDF blueprints floor by floor | Help preparing bids |
| Industrial systems integrator outside Dallas | Field technicians photograph an unlabeled part on the shop floor | Claude identifies it in seconds; the manual process took hours |
| Liberty Trailers, a three-plant Indiana trailer manufacturer owned by Mike Teso | Reconciliation tool for a newly acquired factory | Built by Teso in about 15 minutes |
| Five-person trucking compliance shop in Tennessee | Rebuilding its core system with Claude | Fuel tax filing error rate fell from 7% to zero |

The cases divide by the kind of help involved. Severino and the Dallas technicians give Claude something to read, a blueprint or a photograph. Teso and the Tennessee team built tools. Liberty Trailers went further when its IT director replaced paper production schedules with live dashboards, in days rather than months.

Circumstances also differed. The Tennessee shop acted under pressure: a market downturn had taken 60% of its clients, and its core software vendor then gave 30 days' notice. After the rebuild, the same five people were set up to handle twice their old peak volume.

Severino's story includes a mistake by Claude. On an early bid he found that it had used a floor-area multiplier in place of real wall measurements, and he has since asked it to "show me your work."